**Going from a test script to a full application**

After a first script has streamed an agent's reply to the terminal, the next question is often how to put that agent behind a chat interface. Anthropic publishes complete applications for this, ready to run, in which Claude Managed Agents (beta) is combined with a popular chat framework. The frameworks covered are Vercel's Chat SDK, assistant-ui, and CopilotKit (AG-UI). All three app quickstarts live in the `managed-agents/` directory of the `anthropics/claude-quickstarts` repository on GitHub.